A Console Admin API key, which lets a program manage a Claude Console organization, has prerequisites. The key can't be created from an individual Claude Console account, so an organization must be set up before the Admin API can be used. Within that organization, the person who creates the key needs the admin role.